A Python webhook handler for self-hosted Claude Managed Agents workers (beta) can hold a request open while its work item runs, and that affects shutdown under uvicorn. The routine that cancels in-flight work belongs in the ASGI lifespan shutdown; with FastAPI, await it after the lifespan's `yield`. SIGTERM makes uvicorn run that code, but only after it has let open requests complete. To put a limit on the delay, start uvicorn with `--timeout-graceful-shutdown`.